Every Friday, an office manager at a property management firm reminds staff to clear out their old Claude conversations by hand. Half of them forget, and chats from the first week of the rollout are still there.

That is the default in Claude Enterprise: conversation content is kept indefinitely until the organization or its members delete it. Retention, the setting for how long content is kept before deletion, replaces the reminders. With a custom retention window, content is deleted automatically on the firm's schedule. The shortest custom window is 30 days, and the setting has no zero-retention option, so a one-week window or immediate deletion isn't possible. The window is organization-wide, which means every team gets the same number. Data reached through the Compliance API follows its own separate retention model.